A lab's research software engineer wants to know what her agent wrote down for itself. So far she has been starting an extra conversation and asking the agent to recite its notes.

That step is unnecessary with the Claude API's memory tool (`memory_20250818`). The tool is client-side: Claude requests file operations, her application executes them, and the files sit in storage she controls. She can open them directly. The Claude Cookbook context engineering notebook (March 20, 2026) does this in Python:

```python
for f in sorted(memory.base.iterdir()):
    content = f.read_text()
    print(f"\n▸ {f.name} (~{count_tokens(content):,} tokens)")
```

Here `memory` is an instance of `MemoryToolHandler`, the notebook's own file-backed handler class, and `memory.base` is the directory standing in for `/memories`. `count_tokens` is the function the notebook calls for the token estimate. After the first session, this loop listed one file, `aging_model_organisms_comparison.md`, at about 2,999 tokens.